One open stream can carry output from two Claude models in sequence. This occurs when a safety classifier refuses the first model's response and the request continues on a second model, whose events join the stream that the app is already reading. The mechanisms behind it are server-side fallback, which retries in the API, and client-side fallback, which retries in the SDK. With Claude Haiku 5.5, the server-side kind is not offered and the client-side kind handles only part of the refusals in a stream.